**Cannot evaluate: classifier outside advisory**

**Cannot evaluate: classifier outside advisory** is a title that the **Claude Approvals** check can show on pull requests under a directory's policy file. It concerns a custom classifier whose `tools` list `reviewers` or `labels`, or that has an input with no `merge`. The title can appear if a rule reads such a classifier's result. These classifiers go only under `advisory`, the rule key for classifiers that run without a rule depending on their answers, in an enforced rule with no `if`.